Testing whether the provider reviews Auto mode actions takes two adjustments in a Claude Desktop on 3P deployment on Amazon Bedrock. First, advice in the test's results table to check a gateway applies to the proxy configured through a base URL key, when there is such a proxy. Second, one setting does nothing with this provider, so its instructions can be passed over: **Server-side Auto mode checks**.